`oncall-init` is the setup skill in Anthropic's claude-tag-oncall plugin, a set of oncall skills for Claude Tag. It writes a section for each team into the oncall memory, the shared workspace notes that every channel reuses. On the subject of severity, that team section captures four things: the team's own severity levels, what each level means for that team, who declares an incident, and how often status updates go out.